**Q: We serve our Zoom UI Toolkit app under a subpath, and the API call is coming back as an HTML page. I suspect the routing or proxy rather than the toolkit. Reasonable?**

Yes, that is where the Zoom plugin's UI Toolkit runbook points. The runbook, `skills/ui-toolkit/RUNBOOK.md` in the partner-built Zoom plugin of anthropics/knowledge-work-plugins, says that if an API returns HTML instead of JSON, you should re-check the route mapping or proxy. For basePath or subpath deployments, where the app lives under a URL prefix instead of the domain root, it also says to verify both the API route URLs and the asset paths. Its decision tree links "works local, fails prod" to a basePath or proxy mismatch.